**Self-check: three AWS addresses for Claude on Amazon Bedrock**

Developers who use Claude on Bedrock's `bedrock-runtime` endpoint, where requests go through the `InvokeModel` or `Converse` API, have three AWS resources to draw on after their first call works. Each exercise gives an address and asks what is found there.

**Exercise 1.** https://docs.aws.amazon.com/bedrock/latest/userguide/bedrock-pricing.html

*Answer.* This is the Bedrock pricing guide. The `userguide` segment of the path shows its home: it belongs to the Bedrock user guide, and it is the pricing documentation that AWS provides for Amazon Bedrock.

**Exercise 2.** https://aws.amazon.com/bedrock/pricing/

*Answer.* The address leads to the Amazon Bedrock pricing page. A developer who sends Claude requests to `bedrock-runtime` uses it as AWS's reference on pricing. It is a different resource from the guide in Exercise 1: the page is on `aws.amazon.com`, while the guide is on `docs.aws.amazon.com`.

**Exercise 3.** https://aws.amazon.com/blogs/aws/introducing-claude-sonnet-4-5-in-amazon-bedrock-anthropics-most-intelligent-model-best-for-coding-and-complex-agents/

*Answer.* Under `/blogs/aws/` sits a post from AWS with the title "Introducing Claude Sonnet 4.5 in Amazon Bedrock". It counts as an additional resource for working with Claude on Bedrock.

**Exercise 4.** A colleague needs AWS's material on Bedrock pricing. Which of the three addresses answer that request?

*Answer.* The addresses in Exercises 1 and 2 do. The Bedrock pricing guide and the Amazon Bedrock pricing page are the two AWS pricing references, and the third address is the blog post about Claude Sonnet 4.5.